Midway through the month, an on-call engineer named Farida notices storage spending climbing. The colleague who normally investigates cost jumps is on leave, and he is the only one who remembers how the tags map to teams and which spikes everyone already agreed were fine.

Sharing a custom skill in Claude Cowork removes that dependency. A custom skill is saved from a task after Claude has been told the team's own rules. Her colleague's `/cost-anomalies` skill knows the tag scheme, the threshold for flagging a cost line, and the spikes the team has already accepted.

Once he shares it with teammates, any infra engineer can run the same analysis, including mid-month when something looks off. Farida can then run `/cost-anomalies` herself and apply the standards the regular report uses.